Before retiring a registered OIDC identity provider in the Claude API, an administrator has to deal with the non-archived federation rules that reference it, either by archiving them or by recreating them against a different issuer. Repointing an existing rule is not an option, since a rule's issuer is fixed. Until no live rule references the issuer, the Archive Federation Issuer call (`POST /v1/organizations/federation_issuers/{federation_issuer_id}/archive`) is rejected with 400.